# Troubleshooting guide: Zoom Video SDK live transcription on Windows

The partner-built Zoom plugin in the anthropics/knowledge-work-plugins GitHub repository documents three common problems with live transcription (real-time speech captions) in the Zoom Video SDK for Windows. Each has a stated cause and a short C++ fix. In the code below, `helper` is the SDK's live transcription helper, `sdk` is the SDK instance, and `transcription` and `manager` point to the plugin example's `TranscriptionManager` wrapper class.

**If transcription is not available,** the guide attributes it to the feature not being enabled for the session. Ask the helper whether transcription can start before starting it:

```cpp
if (helper->canStartLiveTranscription()) {
    helper->startLiveTranscription();
}
```

**If no messages arrive,** the guide names two possible causes: nobody is speaking, or audio is not connected. Its fix addresses the second by connecting audio in `onSessionJoin()` ahead of the call that starts transcription:

```cpp
void onSessionJoin() override {
    sdk->getAudioHelper()->startAudio();  // Connect audio first
    transcription->StartTranscription();
}
```

**If the language is wrong,** the guide's explanation is that the spoken language was not set correctly. Walk the available languages, match the ID you want, and hand that language object to `SetSpokenLanguage`:

```cpp
auto languages = manager->GetAvailableLanguages();
for (auto lang : languages) {
    if (wcscmp(lang->getLTTLanguageID(), L"en") == 0) {
        manager->SetSpokenLanguage(lang);
        break;
    }
}
```

That loop selects English. The common codes that the guide lists are `en` for English, `es` for Spanish, `fr` for French, `de` for German, `zh` for Chinese and `ja` for Japanese.